In the `/demand-received` skill of the claude-for-legal litigation-legal plugin, a direct match means the matter log holds a matter with the same counterparty as the demand letter's sender. If that matter is active, Claude flags the letter as almost certainly the same matter and recommends adding it there instead of opening a new one, updating `related_matters` if it is a tangent. If the matter is closed, Claude flags that the counterparty is back. The user then decides whether it is a new dispute (open a new matter) or a resurrected one (reopen or amend).